One of two data centers is closing at a regional courier firm, and both currently serve the private link between Claude and the parcel-tracking system. The developer assigned to the move opens the steps for tearing the whole link down.

Full removal of an MCP tunnel in Claude Enterprise is permanent, and it is the wrong procedure here. Since the other cluster or host keeps serving the tunnel, the fitting procedure is removing one cluster or host.

Two more cases also lead elsewhere. If the firm suspects a compromise, it follows the procedure for responding to a compromised MCP tunnel instead of ordinary removal. If the tunnel in claude.ai dates from the research preview, the developer reads "Upgrading from research preview" first. Such a tunnel can be recognized by its page, which shows a **Beta** badge or **Beta token**, or has no **Connect tokens** section.